# What forking a message thread does not do

`thread.fork()` belongs to the SDK helper for message threads, a beta feature of the Claude Messages API (header `message-threads-2026-08-12`) where the server stores a conversation and later turns send only new messages. C# and Go write `thread.Fork()`, PHP `$thread->fork()` and Ruby `thread.fork`. Five assumptions about it are wrong.

**"It calls the API."** Forking sends nothing. It copies three things: the conversation, the fields and the request options.

**"The fork's first turn is a small continue request."** That turn is a new create request containing the full conversation.

**"Parent and fork stay linked."** After the fork's first turn, the two are independent threads.

**"I can fork from the second reply of a ten-turn chat."** There is no such branch point, because a fork always begins from the whole conversation. Dropping later turns takes a different tool: read `thread.params` (the helper's fields and conversation), cut `messages` back, and create a new helper from the result.

**"A fork is always a safe way to change the system prompt."** It often works. A thread that has a response can't change `system`, `tools` or a fixed field (a value the API stores with the thread), but a fork can, provided the update precedes its first turn:

```python
variant = thread.fork()
variant.update(...)  # before the fork's first turn
```

The exception involves thinking. Forks carry the thinking blocks along, so for a `system` or `tools` change on a model with preserved thinking, start from the params and omit those blocks.